**How to run the compliance and medication checks at a study visit**

The clinical-trial-protocol skill in Anthropic's anthropics/healthcare repository directs Claude to write visit procedures into Sections 6.5 (compliance, 30-line target) and 6.6 (concomitant therapy, meaning other medications taken during the study, 50-line target) of a preliminary protocol. Arranged as a checklist, they run as follows.

1. **Gather evidence that suits the intervention.** For an oral drug, count the returned pills, read the participant's daily diary and consult pharmacy dispensing records. For an IV or injectable product, rely on direct observation in clinic and infusion logs. For a device, use interrogation if applicable, the device diary and follow-up assessments. Pharmacy records review and Interactive Web Response System (IWRS) tracking are further methods.
2. **Record compliance and go over it with the participant.** Note the reason for any non-compliance.
3. **Respond to problems.** The investigator talks with the participant, looks for barriers, and provides education and support. Should non-compliance persist, study discontinuation per Section 7 is considered.
4. **List every concomitant medication.** Enter its name, dose, route, frequency, indication, start date and stop date, and record it in the electronic case report form (eCRF). Document changes in real time.
5. **Have the investigator review the medications** for drug-drug interactions and prohibited drugs.
6. **Recognize what is allowed.** Permitted medications include standard of care for the underlying disease, supportive care, treatment for comorbidities and rescue therapy for breakthrough symptoms. Over-the-counter products are generally acceptable unless contraindicated, and vitamins and supplements are generally acceptable but need documenting.